A release manager wants an agent to respond to pushes to one repository, beginning today. She has no interest in the months of earlier pushes and worries that turning the agent on will flood it with history.

MCP Events, an official Model Context Protocol (MCP) extension in Beta, covers this at subscription time. The client subscribes with an event name and arguments, here the push event type and an argument selecting the repository, in whatever form the event type's `inputSchema` defines. It must use one of the delivery modes (poll, push or webhook) that the event type lists. The cursor, a position in the event stream, decides where delivery begins, and a `null` cursor means "start from now". If the event type lists poll, the first request has this shape:

```
events/poll {name, arguments, cursor: null}
```

Only events from that moment onward reach her agent.